Role requirements for claiming subscriber API credits, the monthly Claude API credits of Max, Ultra, and Team plans, apply in two places, and the person claiming needs both roles:

| Where | Role needed |
| --- | --- |
| Claude Max or Ultra plan | The subscriber |
| Claude Team plan | Primary Owner or Owner |
| Claude Console organization | Admin or Billing |

Having no Console organization yet isn't a blocker. One can be created in the Console at platform.claude.com beforehand, or during the claim flow itself.